**What triggers `workflow_run_open`?**

It's a Claude Managed Agents (beta) error code that comes with a 400 when a session has an open dynamic workflow run. Changing the session's `agent` through `sessions.update()` returns it while any run is open, and paused runs count as open. An archive or delete might also be refused with a 400 whose `error.details.error_code` can be `"workflow_run_open"`, whatever status the session reports, though the server might accept those requests and end the run. Interrupting the session won't clear the `sessions.update()` error, since an interrupt ends no run. Ask the agent to stop its runs, or wait for every run's `workflow_run.status_ended`, remembering that a paused run might not end by itself.